**I keep seeing "core resources" mentioned for Claude Managed Agents. I assumed those were agent, tool and event. Is that right?**

Only one of those three is correct. The three core resources of Claude Managed Agents are agent, environment and session. Tools and events do appear when you build on the platform. In Anthropic's on-demand webinar "How to ship and scale agents with Claude Managed Agents", participants stream events and wire up custom tools, but neither is counted among the three core resources. The stated learning goal of that webinar is how to build and ship a production-grade agent with the agent, environment and session resources. It teaches this through a hands-on build of an incident-investigator agent.